The `app/` directory in the support-desk example of Anthropic's single-agent-loop-kit holds the system as it starts. It consists of a router and six subagents, and each subagent has its own prompt, tools and context. This is the "before" system: its gaps were left in on purpose because it is there to be audited. The example's README warns readers not to copy `app/` as a starting point.